**`drop_thread` and `session_thread_id` (Managed Agents, Python)**

`drop_thread(thread_id)` forgets every tracked tool call whose `session_thread_id` matches. It exists because, when the Claude Managed Agents server closes a subagent's call, the session stream (beta namespace) can show only the thread's status. The reference loop (Python 3.11+, `anthropic` 2.19.0+) invokes it on `session.thread_status_terminated`, and on `session.thread_status_idle` unless `stop_reason.type` is `requires_action`.

```python
case "session.thread_status_idle":
    if event.stop_reason.type != "requires_action":
        drop_thread(event.session_thread_id)
case "session.thread_status_terminated":
    drop_thread(event.session_thread_id)

def drop_thread(thread_id: str) -> None:
    for call in list(calls.values()):
        if call.session_thread_id == thread_id:
            del calls[call.id]
```